**Can I add a status filter halfway through paging the Claude Enterprise increase requests?**

No, begin again from the first page. In the Spend Limits API, `GET /v1/organizations/spend_limit_increase_requests` and `GET /v1/organizations/spend_limits/effective` use an opaque cursor: each response holds up to `limit` rows and a `next_page` value. Send that value back unchanged as the `page` parameter, and keep going until `next_page` is `null`.

A cursor is bound to the filters that issued it. Changing `user_ids[]`, `period[]`, `status[]` or `actor_ids[]` while passing an old cursor returns a 400 with "cursor does not match current query parameters". Drop the `page` parameter, apply the new filter, and start a new sequence.